Claude Sonnet 5.6, Sonnet 5.5 and Sonnet 5 share one Batch API price: $1 per million input tokens and $5 per million output tokens for asynchronously processed requests. Claude Sonnet 4.6 is batched at $1.50 input and $7.50 output. Two older models carry the same $1.50 / $7.50 listing, although both are retired with one exception each. Claude Sonnet 4.5 continues on Amazon Bedrock's `bedrock-runtime`, and Claude Sonnet 4 continues on Claude Models on Google Cloud (Google managed).